**Troubleshooting: Claude can't reach my system**

These entries cover MCP (Model Context Protocol) servers, which give Claude tools for acting on a system, and command line tools (CLIs) that Claude Code runs.

**The remote MCP server responds from my office computer, but chat in the Claude app won't connect.**
Chat connects to a remote MCP server from Anthropic's cloud and not from your computer, so a successful test on your own machine doesn't show that chat can get through. The server has to be reachable over the public internet on the standard HTTPS port, 443. A server on a private network, behind a VPN, or blocked by a firewall won't connect.

**The server works in the Claude desktop app but not on my phone.**
Check whether it is a local MCP server. A local server runs on one person's computer, where Claude Code or the Claude desktop app can use it. Chat on the web or on a phone can't. Reaching those requires a remote server hosted on the internet, which takes a little more work up front.

**Members of our organization can't use the server in the Claude app.**
On Claude's Team and Enterprise plans, an Owner of the organization adds a remote MCP server for everyone in it. Members can use it in the Claude app only after that step, so ask an Owner.

**Claude Code ran our CLI on my laptop, but in a cloud session it can't.**
A Claude Code cloud session starts on a new virtual machine with a copy of your code. A CLI that you set up on your own computer can be missing there, or present but signed out.